**`claude plugin disable <name>@synced`**

This shell command turns off a single synced plugin in Claude Code, that is, a plugin that loads because it is turned on for your claude.ai account.

```bash
claude plugin disable <name>@synced
```

It saves `"<name>@synced": false` in your user-level `enabledPlugins` setting. The **Installed** tab of `/plugin` inside a session saves the same entry. A plugin that your organization requires can't be turned off this way.